`npx` is the command that Claude Desktop's config entries use to run the example MCP App servers, and it fetches the latest published version each time. If an entry in `claude_desktop_config.json` stays beyond trying the example out, the version should be pinned, as in `@modelcontextprotocol/server-map@2.0.1`:

```json
{
  "mcpServers": {
    "map": {
      "command": "npx",
      "args": ["-y", "@modelcontextprotocol/server-map@2.0.1", "--stdio"]
    }
  }
}
```